`max_tokens`, set inside the `params` object of each request in a Claude API Message Batch, is the maximum number of tokens to generate before stopping. It is an upper bound and not a target length, because the model may stop before reaching it. The highest value allowed depends on the model, as different models have different maximums. The parameter is a number in the beta `POST /v1/messages/batches` body.